An IT administrator named Tomás keeps adding extensions to the Claude setup his organization runs in Slack. His script has worked for weeks, but today an update that adds one more is rejected, and he wonders whether he mistyped something or hit a ceiling.

The error code tells him which. The beta Claude Tag organization API calls these extensions Plugins, and it answers with HTTP status 400 and `plugin_limit_exceeded` when two conditions hold: the update adds an entry, and the list would then hold more distinct entries than the limit. The count is of distinct entries. The accompanying `details` object is `BetaPluginLimitExceededErrorDetails`, whose only field repeats the code:

```
error_code: "plugin_limit_exceeded"
```

A Plugin that the organization cannot use produces a different code, `plugin_not_available`, so Tomás knows this refusal is about the size of the list.